**Q: My chat jumped from Sonnet 5.6 to Sonnet 5.5 on its own. I assumed the second answer was just part of the original request, priced as Sonnet 5.6. Is that right?**

No. What you saw is automatic model switching, which re-runs a request flagged by a safety classifier on another Sonnet model in the same conversation. If that setting is on and a Claude Sonnet 5.6 or Sonnet 5.5 chat moves to another model after a block, the fallback response is a separate charge, priced at the rates of the model that actually answered. Your second answer came from Sonnet 5.5, so Sonnet 5.5 rates apply to it. Anthropic also provides a credit to make up for the cache miss on that fallback request.